**Four mistaken beliefs about automating Workload Identity Federation on Claude Platform**

Workload Identity Federation (WIF) has three resources: service accounts (the identities that federated tokens act as), issuers (registered OIDC providers) and rules (which bind an issuer to a service account). The Claude Admin API manages them with an `org:admin` OAuth token.

**"Every rule has to be clicked together in the Console."** The `org:admin` rule for your automation workload does have to be made in the Claude Console. Once that workload's client is configured for the rule, it can create and manage issuers and workspace-scoped rules at `https://api.anthropic.com/v1/organizations/`. A curl-based workload does the same with its minted token in `ANTHROPIC_AUTH_TOKEN`. Its federated token acts as a service account and cannot perform every operation that a user's token can.

**"Moving to infrastructure as code means starting from zero."** Whatever the **Connect workload** wizard produced should be kept. List it, then import it into your state instead of recreating it. In Python:

```python
import anthropic

client = anthropic.Anthropic()
for issuer in client.organization.federation.issuers.list(limit=20):
    print(f"{issuer.id}: {issuer.name}")
```

**"Registering an issuer always means supplying keys."** An issuer's `jwks` field controls how Anthropic gets the signing keys, and its `type` picks the method. When the provider serves `/.well-known/openid-configuration` at the issuer URL, `{"type": "discovery"}` is the whole value.

**"Unwanted resources are removed with a delete method."** The Python SDK call for retiring a service account or an issuer is `archive`, which takes the ID:

```python
old = client.organization.service_accounts.archive("svac_01ABCDEFabcdef0123456789XY")
print(old.archived_at)
```

The object that comes back carries an `archived_at` field. `client.organization.federation.issuers.archive("fdis_...")` behaves the same way for issuers.